Marta runs a small landscaping firm and keeps her commitments on sticky notes, in her head and in old chats. She wants one list that she can edit herself and that her AI assistant can also update, so that the two never work from different versions.

The task-management skill in Anthropic's productivity plugin is built for this. The plugin lives in the GitHub repository anthropics/knowledge-work-plugins, is primarily designed for Cowork, Anthropic's agentic desktop application, and also works in Claude Code. The skill provides simple task management through one shared markdown file, `TASKS.md`, which both Claude and the user can edit. Marta installs the plugin with two commands:

```
claude plugin marketplace add anthropics/knowledge-work-plugins
claude plugin install productivity@knowledge-work-plugins
```

She can then type into `TASKS.md` by hand or ask Claude to make changes, and both kinds of edit land in the same file.